Evaluation thresholds for a Claude ticket-routing classifier are the benchmarks that define a good result. An evaluation script can report accuracy and the token usage behind cost per classification, but those numbers carry no verdict until they are compared with clearly established targets. Once thresholds exist, a team can judge at scale, and on impartial evidence, which routing method works best and which changes would bring the classifier closer to its requirements.